# A trial's timeline in the clinical-trial-protocol skill

The clinical-trial-protocol skill in Anthropic's anthropics/healthcare repository has Claude describe a trial's timing in three parts of the Protocol Summary: the Synopsis table, the Schema (a text-based flow diagram) and the Schedule of Activities (SoA), which maps procedures to visits.

**Screening.** The SoA window is ≤28 days. The Schema shows this period's duration and key activities. Height is measured only here, and the pregnancy test for women of childbearing potential (WOCBP) uses serum at this stage.

**Randomization and baseline.** An RCT's Schema shows randomization with its allocation ratio, 1:1 for example. Baseline is Day 1, and its physical exam is a complete one.

**Treatment.** The Schema gives every arm a label, a target enrollment, intervention details and a treatment duration, and it marks time points such as Baseline, Week 4, Week 12 and End of Treatment. Early visits have a window of ±1-3 days, mid visits ±3-7 days, and late or monthly visits ±7-14 days. Interim physical exams are directed, and pregnancy testing at visits uses urine. The SoA scores performance status with ECOG/Karnofsky and lists disease assessment imaging as CT/MRI/PET per RECIST.

**Follow-up and study end.** Follow-up visits have the widest window, ±14-28 days. The final visit's physical exam is again complete. The Schema labels the follow-up visits, shows the period's duration and key assessments, and marks the study end.

**Totals.** The Synopsis keeps two clocks. Participant Duration lists screening (up to X days), treatment and follow-up (weeks or months) and total participation (months). Study Duration lists enrollment, treatment/intervention, follow-up and the total, each in months.